Planning a move from ES256 to RS256 signatures, the team behind a furniture-assembly gig app adds a column that records which algorithm each worker's Claude login started with. The idea is to verify renewed tokens for older sessions the old way.

That column would give the wrong answer. With signing in with Claude, a Beta Service, the ID token signing algorithm is a setting of the app, switched in the Claude Console, and a refresh follows the same setting. Once a switch takes effect, a refresh returns an ID token signed with the new algorithm, even for people who signed in before the change. A worker who logged in under ES256 gets an RS256 token at the next refresh.

The team can drop the column. Outside of the switch itself, the app accepts only the algorithm that it is set to.